A KMS outage, meaning downtime in the customer's key management service, is one example of an event that can stop Anthropic from reaching a customer-managed encryption key (CMEK). Claude requests that store data under the key might still succeed for up to 1 hour after that happens. Past that point they fail, and they keep failing until Anthropic can reach the key again.